**Coming from Claude Opus 4.8 and saw "task budgets" mentioned for Claude Opus 5.6. What are they, and are they on automatically?**

A task budget tells Claude Opus 5.6 how many tokens it has for a full agentic loop, meaning the whole run of an agent's task. The feature is in beta and is not available without opting in: the request needs the `task-budgets-2026-03-13` beta header. Trying a task budget is one of the recommended changes for your starting model. The same recommendation applies to applications migrating to Claude Opus 5.6 from Claude Opus 4.7, Claude Opus 4.6, Claude Opus 4.5, or Claude Opus 4.1.